**Q: I assumed that since the Claude Agent SDK is a library I call from my own code, Anthropic doesn't collect anything when I use it. Is that correct?**

That assumption is wrong. When you use the Claude Agent SDK, Anthropic collects feedback, which includes three kinds of data:

- usage data, such as code acceptance or rejections,
- associated conversation data, and
- user feedback submitted via the `/bug` command.

How this data is used is covered in Anthropic's data usage policies at https://docs.anthropic.com/en/docs/claude-code/data-usage. Anthropic also applies safeguards to it, including limited retention periods for sensitive information, restricted access to user session data, and clear policies against using feedback for model training.